**Moving users one group at a time**

Keeping claude.ai reachable until the final group has imported its history, announcing a firm cutoff date, and giving every person a brief checklist are all parts of Anthropic's recommended way to leave Claude Enterprise for Claude Desktop on 3P (Claude Desktop running on a third-party provider). For a stretch, the old and new deployments operate side by side while successive sets of users switch over. This approach is called moving in waves. It belongs to the fourth of five phases, after planning, environment setup, and user preparation, and it starts with a pilot; winding down Claude Enterprise comes last.